`inbox-searcher`, the email search subagent in Anthropic's email-agent demo, is illustrated in `email-agent/agent/CLAUDE.MD` (GitHub repository anthropics/claude-agent-sdk-demos) with four sample user requests that suit it:

- "Find all invoices from Q4"
- "Show me emails from my boss last month"
- "Search for emails about the project deadline"
- "Find all unread emails with attachments"

These examples show the demo's agent the kinds of request to route to that subagent.